**Q: Was "Stop babysitting your agents" at Code w/ Claude 2026 just a conceptual talk, or did it promise an actual build?**

It promised an actual build. The session's description said attendees would see one Claude Code routine built end to end. Routines, as that description frames them, make Claude Code a proactive teammate that reads a repository and opens a pull request before the developer has opened their laptop.

Alongside the demonstration, the description listed a teaching goal: attendees would learn the three kinds of decisions behind any routine, which it named as trigger, context and steering. The session was therefore billed as combining one complete worked example with decisions meant to apply to any routine.